**The Claude Academy strict tool use demo**

A Claude Academy demo recorded in September 2026 tested strict tool use, the Messages API flag `strict: true` that makes tool input match a schema. It sent 100 plain-language stamp requests to Claude Haiku 4.5 (`claude-haiku-4-5`) with a tool named `queue_stamp_request`, and a Pydantic validator checked every call. In the first run, with a handwritten schema and strict off, the validator rejected 79 of the 100 requests. In the second, with the schema generated from the validator and strict on, it rejected none. Results may differ on newer models.